Vaults and vault credentials in Claude Managed Agents (beta) can still be read, archived or deleted from a `limited` cloud sandbox with the session's organization's key. Another organization's key gets 403 on reading or archiving them, in stages from December 14, 2026. Do not archive or delete one from the sandbox in order to replace it. Afterward the credential, or each credential in the vault, can't be used again, and creating the replacement can fail with any key. Make both calls from your own machine, CI or servers.